What the business owner has to do, rather than what an email mostly consists of, determines where the email is filed. That is why a question outweighs a receipt when both appear in one thread. Knowing the sender personally does not turn a newsletter into something to act on, so it stays in "Handled," the bucket reported only as a count. Both rulings are edge cases in the triage rules of the inbox-manager skill in Anthropic's Small Business plugin.